**I'm new to Claude Science. I hooked up our lab machine with the Add compute command, and the code can't reach everything it needs. Can I lift the restrictions, and is that risky?**

Code on a machine connected with the **Add compute** command runs in a sandbox, which helps protect your machine and data by limiting the files and sites it can reach. You can turn the sandbox off when code needs more, although an Owner can block that on Team and Enterprise plans. If the command says your admin doesn't allow it, keep the sandbox or ask an Owner.

The risk is real. Unsandboxed code can do anything you can there, including deleting files and sending your passwords and data to anyone. In **Auto** mode, Claude can run code without asking first.